Before a recipe-planning startup starts sending conversation text to its monitoring dashboard, the lead developer asks two questions: who will be able to read those chats, and how long will they stay around? She looks for the answer among her Anthropic settings.

The answer is in her observability platform. OpenTelemetry tracing for the Claude API has a Full content mode (`content` in the Anthropic SDK), in which spans, the steps of a trace, include model prompts and responses. The observability platform that receives this content stores it under its own access and retention settings.

So the step to take is to open those settings on the platform and check that they meet her organization's requirements. If she isn't ready to do that, the default Metadata only mode (`metadata_only`) still provides identifiers, timing, status and token counts without prompts or responses.